**What does "triggering" an Agent Skill mean mechanically?**

It means that Claude reads a file. Every Agent Skill is a directory with a main instruction file called `SKILL.md`, and Claude triggers the Skill by printing that file with a bash call in its code execution environment. Suppose a custom Skill named `pdf-processing` is equipped and the user writes, "Extract the text from this PDF and summarize it." The request matches the Skill's description, so Claude runs:

```bash
cat pdf-processing/SKILL.md
```

The output of that command puts the Skill's instructions into the context window, where they were absent until then. Claude follows those instructions to finish the extraction and the summary.